# Reply to a teammate: which settings may a fallback credit retry drop?

Hi Priya,

You asked why one refused `claude-opus-5-5` request redeemed its fallback credit token (the beta token that a retry on a fallback model presents) and another didn't, when the fallback model rejected a setting in both. The beta on the refused request decides it.

The first request was sent with `server-side-fallback-2026-07-01`. A token from such a request lets the retry leave out `thinking`, `output_config.effort` or `output_config.task_budget` when the fallback model rejects that value. The field has to be deleted, and putting another value in its place isn't allowed.

The second used `fallback-credit-2026-07-01`, and the fallback model rejected its `thinking` value. With any token other than the first kind, a rejected setting leaves no valid retry, apart from effort and speed. Send that one without the token.

Effort and speed have their own rules:

- **Effort.** We call the Claude API, where the retry can change, add or remove the top-level `output_config.effort`. Claude Platform on AWS and Microsoft Foundry allow the same. The freedom is gone if the token came from a message thread, or if the retry also has to leave out `thinking` or `output_config.task_budget`.
- **Speed.** We can always take `speed: "fast"` off. We can't put it on a retry whose original lacked it, and keeping it requires a fallback model with fast mode.

You also proposed sending `{"type": "disabled"}` for `thinking` on every retry. That works only where the refused request left `thinking` out, and it stops working once the retry also omits a rejected field under the `server-side-fallback-2026-07-01` rule. Please gate it on both checks.

Marco